A math tutoring service lets Claude reason through a problem before answering the student. Its code was built for an earlier Claude generation, and it controls how much Claude reasons by setting a token number on each request. The team is now upgrading to a Claude 4.6 or later model on the Claude API and wonders whether to carry that number over.

The old setup is extended thinking, configured with `budget_tokens`. On Claude 4.6 and later models, the migration step is to move from extended thinking to adaptive thinking. Thinking depth is then controlled with effort, so effort is the setting that the team tunes for harder or easier problems.

The change also matters for the choice of model: Claude 4.7 and later models return a 400 error for `budget_tokens`, so the old configuration can't be kept there.